Clear Street Studio, a connector that links Claude to Clear Street accounts, can search activity over a date range. The search can target either an account or a legal entity. The connector also supplies what its marketplace listing calls reference data, which is a list of the accounts and entities that the signed-in user has access to.